**A saved setting that has no effect**

Toolset-wide defaults can keep governing an MCP tool even though the agent shows a per-tool entry for it and no request returned an error. On Amazon Bedrock, where Claude Managed Agents is in beta, this is how a wrong name looks. When the name in an entry of the MCP toolset's `configs` (`Configs` in C# and Go) corresponds to no tool, the intended tool follows `default_config`, spelled `defaultConfig` in Java and PHP and `DefaultConfig` in C# and Go.